**`claude plugin install`, `enable`, `disable`, and `uninstall`**

These four `claude plugin` subcommands are ordinary terminal commands that manage Claude Code plugins without starting a session. They change the same settings as the in-session `/plugin` panel. Each accepts `--scope` to target one scope. Their defaults differ when the flag is omitted: `enable` and `disable` act on the most specific scope whose settings already list the plugin, and `install` and `uninstall` act on user scope.